**The three areas of skills testing**

Anthropic's Complete Guide to Building Skills for Claude states that, based on early experience, effective skills testing typically covers three areas. Triggering tests check that the skill loads at the right times. Functional tests verify that the skill produces correct outputs. Performance comparison sets out to prove that the skill improves results against a baseline without it.